**What a script on the `PATH` handles in a Claude Desktop SSH session**

A script placed as the first `ssh` on the `PATH` of a Mac or Linux device opens the connection for Claude Desktop, but it doesn't carry out everything that follows. Commands, file transfers, and terminals on that connection go through a different program. This division applies while no `ssh` program is pinned with `sshClientPath`, and the program doing the later work is `/usr/bin/ssh`.